**Limits of the prospect ratios in Claude's gift pyramid**

The prospect ratios in a gift pyramid that Claude draws in the Claude app state how many qualified prospects stand behind each gift in a fundraising campaign. They are sector rules of thumb, so an organization's actual close rate may be better or worse. The pyramid is a stress test, not a verdict on whether to launch. A user who knows their own conversion rate, such as 2-to-1 at the top tier, can tell Claude, and the prospect counts adjust accordingly.